While comparing vendors, a tax director meets a trademarked phrase in Thomson Reuters material and wants to know what it actually promises. Fiduciary-Grade AI™ is the name Thomson Reuters gives to its approach to professional AI. As Anthropic's July 8, 2026 article reports, the company defines it as AI with three properties: it is grounded in authoritative content, shaped by deep domain expertise, and embedded directly into professional workflows. The stated aim is outputs that are transparent, verifiable and defensible when the stakes are high. The term describes a whole system and not a single model. Claude is a model partner in it, while the professional-grade result comes from combining Anthropic's frontier models with Thomson Reuters' authoritative content, domain expertise, workflow integration and evaluation infrastructure.